The pia-generation skill in Anthropic's claude-for-legal privacy-legal plugin sets a citation standard for its research into what makes a privacy assessment mandatory. Claude is told to cite the controlling statute, regulation or regulator guidance with pinpoint references, to verify that the authority is current, and to "Flag uncertainty rather than guess." The skill's stated reason is that assessment thresholds and definitions shift through new state laws, rulemaking and enforcement guidance.